**Briefing: Company, Event and Watchlist Tools in the Quartr Plugin**

*What it is.* Quartr appears as a plugin in the Claude marketplace on claude.com, where it can be added through an "Add to Claude" option. The marketplace entry presents it as financial data and AI infrastructure for company research, and it lists the plugin's tools by name. This briefing covers three groups of those tools, plus one tool for financial data.

*Companies.* Four tool names refer to companies:

- `search_companies`
- `get_company`
- `list_companies`
- `list_related_companies`

*Financial data.* A single tool, `get_financials`, is named for financials.

*Events.* Another four tools have events as their subject:

- `list_events`
- `get_event`
- `list_event_types`
- `get_event_summary`

*Watchlists.* This group is the largest of the three, with seven tools:

- `list_watchlists`
- `get_watchlist`
- `create_watchlist`
- `rename_watchlist`
- `delete_watchlist`
- `add_to_watchlist`
- `remove_from_watchlist`

*Reading the names.* Every name begins with a verb. The company tools start with search, get or list, and the event tools start with list or get. Only two of the watchlist tools, `list_watchlists` and `get_watchlist`, share those verbs. The other five begin with create, rename, delete, add and remove, which are verbs of change. Two tools in the company group start with list (`list_companies` and `list_related_companies`), and the same holds for the event group (`list_events` and `list_event_types`).